**Troubleshooting keyboard editing in Claude Design**

In Claude Design, a design's canvas holds artboards, and artboards hold layers such as text, shapes, and images.

**The arrow keys don't move my layer.** Inside an artboard, arrows move you to the next or previous layer, whether or not Shift is held. Plain arrows move an object only when it is an artboard selected with Space on its title, at one pixel per press or 10 with Shift. Moving a layer takes Option (Alt on Windows) plus an arrow.

**I pressed F6 and my text edit never ended.** F6 moves focus onward among the top bar, canvas, and properties panel, and Shift+F6 goes backward. It pulls you out of a text edit without ending that edit, so press Escape or Tab beforehand. Cmd+F6 (Ctrl+F6 on Windows) does the same job as F6.

**F6 doesn't reach the toolbar over my selection.** That floating toolbar is there only while the properties panel is closed and something is selected. Close the panel and try F6 again. Once there, use the arrow keys or Tab to reach controls, Home and End for the first and last, and Escape to return to the canvas with the selection intact.

**Delete removed the wrong layer.** In the properties panel's list of layers, Up and Down move between rows, and Right and Left expand or collapse a row before moving in or out. Delete, Backspace, and Cmd+X (Ctrl+X on Windows) act on the canvas selection, which may differ from the row you moved to. Press Return on the row first. Return or Space selects that layer on the canvas, and a second Return on a text layer edits it.